**Decision guide: changing a Claude API conversation midway without losing the prompt cache**

Prompt caching reuses an unchanged prefix of a request. Several changes that would invalidate it at the top level of the request can be moved into a system message inside `messages[]`, placed after the cached prefix. Three changes have such a form: tool definitions, system prompt content and, on some models, `effort`. Their availability is set separately, so support for one does not imply support for another.

**New instructions are needed.** Editing the top-level system prompt invalidates the system and messages caches, leaving only the tools cache. On supporting models such as Claude Opus 5.6, append a `{"role": "system", "content": "..."}` message instead, with no beta header.

**A tool must be added or removed.** Use `tool_addition` or `tool_removal` blocks, behind `mid-conversation-tool-changes-2026-07-01` or `inline-tools-2026-09-15`. Claude Sonnet 5.6 supports them; Claude Sonnet 5 does not.

**`effort` must change.** Send a system message with empty `content` and the new value in `output_config`, behind `mid-conversation-output-config-2026-07-01`. This works on Claude Fable 5.2, Claude Mythos 5.2, Claude Fable 5.1, Claude Mythos 5.1, Claude Opus 5.6, Claude Opus 5.5, Claude Opus 5, Claude Sonnet 5.6, Claude Sonnet 5.5 and Claude Haiku 5.5 (on Claude Haiku 5.5 with thinking on only). For other models, hold effort constant per route.

**A reminder is wanted on each turn.** Injecting it and deleting it on the following request rewrites history and breaks the cache. One safe alternative is a text block placed after the `tool_result` blocks of the user message and never removed.

**A different `tool_choice` is wanted.** Change it directly. It costs the messages cache only, like a change in images or message content.